Halfway through a conversation, a road-trip planner adds a hotel-search tool once the user settles on a route. The developer resends the full history each time, yet wonders whether Claude can still draw on the reasoning it did earlier about driving distances.

That reasoning lives in thinking blocks, which the Messages API returns alongside the answer. Returned blocks aren't used automatically: checks known as preserved thinking determine whether Claude can use the blocks sent back from earlier turns. Changing the system prompt, the tools or earlier messages can make later thinking blocks invalid, so he should compare the tool swap against the preserved thinking rules, which say which edits are safe.

Blocks go back unchanged, even empty ones. In Python, he appends the whole response:

```python
messages.append({"role": "assistant", "content": first.content})
```